Permission-bound and auditable are the two qualities that a Claude marketplace listing attaches to Claude's access to iManage content. In the listing's words, customers can "ensure permission-bound, auditable Claude access as your AI strategy evolves." The claim belongs to the iManage Work page and concerns the iManage Work Connector for MCP, which connects governed iManage content to Claude.